A drone photography booking service never runs its weather lookup, although Claude clearly asks for it. The developer checks why the reply ended by reading the opening event of the stream, where the value is always empty.

In a streamed Claude Messages API response, `message_start` carries `"stop_reason": null`. The actual reason arrives near the end, in `message_delta`. When the reply ends in a tool call, as in this sample from `claude-opus-5`, the last events are:

```sse
event: message_delta
data: {"type":"message_delta","delta":{"stop_reason":"tool_use","stop_sequence":null},"usage":{"output_tokens":89}}

event: message_stop
data: {"type":"message_stop"}
```

The sample's `message_delta` also reports `usage.output_tokens`. The service should read `delta.stop_reason` from this event and run tool calls only when the value is `tool_use`. Seeing a `tool_use` block open earlier in the stream is not the signal to run it.